# Configuring Google sign-in for Vertex AI in Claude Desktop

Google sign-in to Vertex AI got a new configuration value in Claude Desktop v1.40609.0 (2026-08-27): `interactive`. The same release deprecated the earlier Vertex value, `oauth`, with a deadline of October 7, 2026, 12:00 PM Pacific Time. A configuration that keeps `oauth` past the deadline has it flagged as invalid, and the app works out the credential kind from the credential fields it finds. Both values belong to the key `inferenceCredentialKind`.